# Questions and answers: a new MCP tunnel that won't respond

These answers cover the manual-credentials Anthropic MCP tunnel that the `/create-docker-mcp-tunnel` command (mcp-tunnels plugin) runs with Docker Compose. cloudflared is the outbound tunnel agent, and mcp-proxy is the proxy behind it.

**Why is my tunnel absent from the agent's + MCP Server picker in the Claude Console?**
Either it has no active certificate or you are in the wrong workspace. Register a CA certificate and open the session in the workspace that holds the tunnel.

**Why does every call return HTTP 500?**
If cloudflared logs `No ingress rules were defined`, it has no local target. Both of these settings must be present in its service:

```yaml
    command: tunnel --no-autoupdate run --url http://localhost:8080
    network_mode: "service:mcp-proxy"
```

After fixing them, run `docker compose up -d`.

**I got an HTTP 502, but the proxy log has no `request started` line. What happened?**
cloudflared hadn't finished registering, or a rolling update was under way. Retry once four `Registered tunnel connection` lines have appeared:

```bash
docker compose logs cloudflared | grep -i "Registered tunnel connection"
```

**Can I test the proxy directly with curl?**
No. `curl https://<proxy>:8080` fails with `wrong version number`, and that result is expected rather than a fault. The proxy listens for plaintext WebSocket traffic, with TLS carried inside the WebSocket stream. Check the tunnel through a Managed Agent or a Messages API request.